**Q: I'm new to MCP and keep seeing "ephemeral tool". Does that just mean a tool that runs quickly?**

It is about state, not speed. The Model Context Protocol proposal SEP-2322 (Multi Round-Trip Requests, created 2026-02-03) defines an ephemeral tool as one for which no state is accumulated on the server side. If the server needs more information to process the tool call, it can start from scratch once that additional information arrives. The proposal's examples are a weather app and accessing email. The other type it defines is the persistent tool, which does accumulate server-side state. To classify your own tool, ask whether the server could simply begin again after receiving the extra input.